# Dropping the home-made click receipt

For a laundromat's machine-reservation agent, a TypeScript developer wrote an `onClick` helper that presses an element and composes a confirmation sentence for Claude.

With the browser toolset class, in beta in the Python and TypeScript SDKs, that sentence is unnecessary. The driver's `left_click` member clicks `input.target` in the tab `input.tab_id` and returns nothing. Claude reads "Clicked." as the result.

The member is named `left_click` in TypeScript too, in snake_case, on a class that extends `BetaAbstractBrowserToolset20260801`:

```typescript
protected override async left_click(
  ctx: BetaToolsetCallContext,
  input: BetaBrowserLeftClickInput
): Promise<void> {
  await this.backend.click(input.target, input.tab_id);
}
```

`backend` stands for your own wrapper around a browser automation library such as Playwright. A Python driver mirrors this with `def left_click(self, context, input) -> None:` and the single line `self.backend.click(input.target, input.tab_id)`.